Halfway through an afternoon of testing, a developer upgrades the agent behind her comic-book inventory app so it can appraise hundreds of issues in the background. She returns to the conversation she opened that morning, asks for a bulk appraisal, and the agent behaves exactly as before.

The upgrade may well have succeeded; she is testing it in the wrong place. In Claude Managed Agents (beta), updating an agent's `multiagent` block to move it from `coordinator` to `multiagent_20261001` leaves existing sessions unchanged. Her morning session predates the update, so it has not gained workflow runs (programs that run many agents in the background) or the ability to define subagents.

She needs to create a new session with the agent after the update and describe the job in a `user.message`. Any long-lived sessions her app keeps open also need replacing before they use the new block.